The founder of a seasonal tax-question chatbot hopes to load a balance before the busy months and draw it down as users arrive. That plan does not fit Claude Platform on AWS or Claude in Microsoft Foundry. Both are postpaid: payment is in arrears only, and prepaid credits are not offered. Usage is counted in Claude Consumption Units (CCUs), an invoicing unit worth $0.01 USD each, and Anthropic reports the quantity every hour to AWS Marketplace for Claude Platform on AWS or to the Azure Marketplace for Claude in Microsoft Foundry. Invoices are issued monthly. The founder's cash plan should therefore set money aside for monthly invoices covering usage that has already happened, with larger amounts for the busy season, instead of scheduling an upfront purchase.